`pip install -U "anthropic[bedrock]"` adds support for Claude in Amazon Bedrock (the `bedrock-mantle` endpoint) to a Python environment. Once it has run, `AnthropicBedrockMantle` is imported from `anthropic` and created with a region. The last line below walks `message.content` and takes the text of the first block whose type is `"text"`.

```python
from anthropic import AnthropicBedrockMantle

client = AnthropicBedrockMantle(aws_region="us-east-1")

message = client.messages.create(
    model="anthropic.claude-opus-5-5",
    max_tokens=1024,
    messages=[{"role": "user", "content": "Name three sorting algorithms."}],
)

print(next(block.text for block in message.content if block.type == "text"))
```